sf-apex is a skill in the Cirra AI Salesforce Admin plugin from the Claude marketplace. According to the plugin's listing, it generates and reviews Salesforce Apex code "with 2026 best practices and 150-point scoring", and it does this using the Cirra AI MCP Server. The tasks it is meant for include writing Apex classes, triggers, test classes and batch jobs.